**`AnthropicBedrockClient` in C#**

`AnthropicBedrockClient`, used with `using Anthropic.Bedrock;`, is the C# SDK client for Claude on Amazon Bedrock. It is constructed from the awaited result of `AnthropicBedrockCredentialsHelper.FromEnv()`, with an exception thrown if that result is null. `Messages.Create` then sends a `MessageCreateParams`. The example calls Claude Opus 4.6, which doesn't support API version `2026-10-21` on Bedrock, so use the SDK's last major version before that API version.

```csharp
using Anthropic.Bedrock;
using Anthropic.Models.Messages;

AnthropicBedrockClient client = new(
    await AnthropicBedrockCredentialsHelper.FromEnv()
    ?? throw new InvalidOperationException("AWS credentials not configured.")
);

var response = await client.Messages.Create(new MessageCreateParams
{
    Model = "global.anthropic.claude-opus-4-6-v1",
    MaxTokens = 256,
    Messages = [new() { Role = Role.User, Content = "Hello, world" }],
});
```